Fatima manages laptops for an engineering group. She removed the Claude Code settings delivered from the server so that the helper configured on each device would take over, and she used to tell everyone to restart before it would.

The helper is a `policyHelper`, defined in MDM (mobile device management) or in `managed-settings.json`. At launch it can be shadowed by cached server-managed settings. Claude Code 2.1.257 (September 1, 2026) changed the timing: a shadowed `policyHelper` runs, or Claude Code exits, as soon as the settings fetch reports those server-managed settings removed, not at the next launch. Fatima no longer needs the restart instruction, though developers should know an exit is a possible outcome.

The same release improved diagnostics, and policy helper refresh failures began showing in `/status`, which is where she looks when a refresh fails.